**When a Claude Code scheduled task doesn't act on the text it was sent**

A caller can POST an alert to a Claude Code cloud scheduled task's `/fire` endpoint and find that the task handled the `text` value as inert context. The cause is that the text is delivered as untrusted data, and acting on it requires an opt-in. To opt in, write the task's saved prompt so that it points to the payload by name, for example "Investigate the alert described in the routine-fire-payload block". The name refers to the `<routine-fire-payload>` wrapper that this research preview feature places around the text.